`invites.list` in the Claude Admin API covers more than open invitations: its results include pending, accepted and expired invites. Its companion `invites.delete` removes one invite, identified by an ID beginning with `invite_`. The Python SDK places both under `client.organization`, and the object returned by the delete call has the invite's `id`.

```python
client = anthropic.Anthropic()

for invite in client.organization.invites.list(limit=10):
    print(f"{invite.id}: {invite.email} ({invite.status})")

deleted_invite = client.organization.invites.delete("invite_015gWxHNr6h6TdRPZTmuCGnn")
print(f"id: {deleted_invite.id}")
```